**Which job deserves a review cycle?**

A grants coordinator at a regional theatre, Devon, has two jobs he could automate with Claude. One is drafting funding summaries that must cover a checklist: budget total, audience served and timeline. The other is sorting incoming mail into three folders. He can build a draft-critique-revise cycle for only one of them this month.

The Claude Cookbook's evaluator-optimizer workflow (December 2024) has one LLM call generate a response while another call evaluates it and gives feedback in a loop. It is particularly effective under two conditions: the task has clear evaluation criteria, and the task gains value from iterative refinement.

The funding summaries meet both. The checklist gives the evaluating call something definite to judge, and Devon knows his summaries improve over several drafts. He sees little to refine in a one-word folder label, so he builds the loop for the summaries.